**Tip object fields in Claude Code's `spinnerTipsOverride`**

*Question:* What goes in the object form of a custom spinner tip, and what are the limits?

*Answer:* Two fields are required:

- `id`: up to 64 letters, digits, `.`, `_`, or `-`. If two entries share an id, Claude Code uses the first.
- `text`: a single line, at most 500 characters. ANSI escapes and control characters are stripped and whitespace is collapsed.

Two are optional:

- `cooldownSessions`: sessions to wait before repeating the tip, `0` to `1000`, default `0`.
- `priority`: `-10` to `10`, default `0`; higher goes first among tips unshown equally long.

Objects go in the `tips` array, need Claude Code v2.1.247 or later, and are honored only from user settings, `--settings`, and managed settings.